# Comparing Tasks 1, 2 and 3 of the initiating-coverage Skill

The first three tasks of `initiating-coverage`, an equity research skill in Anthropic's anthropics/financial-services repository, supply the research, the model and the valuation behind a first-time coverage report. They differ in what they need and in what they hand back.

| | Task 1: Company Research | Task 2: Financial Modeling | Task 3: Valuation Analysis |
|---|---|---|---|
| Prerequisite | Company name or ticker | 10-K or financials access | Financial model from Task 2 |
| Work | Research business, management, industry | Build projection model | DCF and comparable companies |
| Output | 6-8K word document | Excel model with 6 tabs | Valuation and price target |
| File form | .md | .xlsx | .md plus Excel tabs added to the Task 2 file |

Task 1 has the lightest entry requirement, since a name or ticker symbol is enough. Task 2 depends on no other task but does need financial data, either the company's 10-K annual filing or other access to its financials. Task 3 is the first that relies on earlier work. It applies discounted cash flow (DCF) analysis and comparable companies to the Task 2 model, and its spreadsheet work goes into that existing workbook as added tabs.

One rule covers all three. The skill's deliverables policy instructs Claude to produce each task's specified outputs and marks every one of them "NOTHING ELSE". Completion summaries, executive summaries, quick reference guides, next steps documents and task completion reports are all named as things not to create. The skill's reason is that "These extras waste context and are not part of the professional workflow."